Reading a captured request body from a fitness-coaching agent's server, a developer spots a user ID field with a value that matches none of the app's members. His proxy already strips the `User-Agent` header, and he wants to know what this value says.

Model calls from a self-hosted Claude Managed Agents server can carry the label `cma-server` in the request body as `metadata.user_id`. The relevant part of the body is:

```json
{"metadata": {"user_id": "cma-server"}}
```

The label is the same on every server, so it doesn't itself identify his deployment, his users, or his sessions. Where a call reaches Anthropic, Anthropic can use the label to count usage of self-hosted Managed Agents. That holds even if a proxy removed the `User-Agent` header, because the label travels in the body. Whether a given call carries the field depends on where the call goes.